**No partial credit when Claude grades against a rubric**

Suppose an eval rubric requires 50 or more reps of pulling leg exercises, 50 or more reps of pulling arm exercises and ten minutes of core work, and a workout plan delivers only two of the three. That plan does not count as correct, because the criteria must be met entirely and anything less is incorrect. This all-or-nothing rule is written into the grader prompt that Claude receives for model-based grading in "Building evals", a Claude Cookbook recipe published March 3, 2024.